**Masking structured values, JWTs and AWS credentials in the Claude Code sandbox**

To mask credentials of particular formats in its sandbox, Claude Code gained several options in version 2.1.224. None of them works without `network.tlsTerminate`, and they count only if set in user, managed or `--settings` settings. For structured env values, the options are `extract` and `onExtractNoMatch`. JWT-aware masking uses `decode: "jwt"` together with `maskClaims`. Re-signing for AWS SigV4 is configured through `awsPairs` and `sigv4`.